Elena is a relationship manager with five calls on tomorrow's calendar: three with clients and two with firms on the other side of a transaction. She wants a short background document for each one before she dials in.

Meeting preparer is built for that task. Among Anthropic's ten pre-built finance agent reference architectures, it sits in the research and client coverage group, and it assembles client and counterparty briefs ahead of calls. A counterparty is the other party in a deal, so both kinds of call on Elena's list are covered.

Meeting preparer comes as a template packaging the skills, tools, and data connections the workflow needs, which her firm can customize to its own data sources and review steps. For desktop use, it can run as a plugin in Claude Cowork or the Microsoft 365 add-ins, with Elena reviewing and approving what it produces.